One catch-all handler wraps every storage failure at a company that builds repair-manual chatbots for bicycle brands: wait, drop the optional fields, try again. It mishandles one of two bucket errors in Enterprise Frontier Safeguards (EFS), which the company offers to its customers.

`storage_not_ready` is a 503 on Messages API requests after a workspace gets a bucket. Waiting is right here: try again in a minute. The setup should also be verified before real traffic is sent.

`grant_required` can appear when a customer's bucket is registered with that customer's user profile ID. Dropping the ID and resubmitting, as the handler does, is the move to avoid, because the registration must not be retried without the user profile ID. The handler should stop at this error and prompt someone to contact the Anthropic account team.